How many pull requests are covered and how large they are, which review level is chosen, how frequently reviews run, and how much fixing the PR Steward agent performs all affect an organization's token bill. Spend limits on Code Review and PR Steward are available to admins who want to cap it. A developer's use of `/ship` is counted as ordinary Claude Code usage. This is how Anthropic bills Claude Ship.